**Answer data questions (Claude Tag use case)**

"Answer data questions" is the Claude Tag use case for analysts and data-adjacent teams. Claude Tag is Claude in Slack, invoked with `@Claude`. Claude runs queries against a data warehouse and returns charts, which requires a connection to BigQuery, Snowflake or Redshift. A connection is a tool that an admin links for the channel. There is one exception to the requirement: charts built from Slack history alone need no connection.